**"Move everyone to Claude Enterprise": keys to remove**

Moving everyone to Claude Enterprise is one of two migration options for Claude Desktop on a cloud provider. The administrator removes the keys that connect Claude to the provider, such as keys that start with `inference` or `bootstrap`. Three more keys are removed as well: `disableDeploymentModeChooser`, `deploymentMode`, and `deploymentOrganizationUuid`. Where settings come from a bootstrap server, any key worth keeping has to be copied into the policy or profile itself.